After getting Lua support for Claude Code installed, a technical writer named Oksana has to add a "further reading" note to her company's onboarding guide. New hires keep asking where they can learn more about the underlying tool, and she wants correct links.

The README of the lua-lsp plugin, in Anthropic's GitHub repository anthropics/claude-plugins-official, has two links under "More Information." The plugin is a Lua language server for Claude Code that provides code intelligence and diagnostics for `.lua` files. Its first link is the Lua Language Server GitHub repository at https://github.com/LuaLS/lua-language-server. Its second is the documentation at https://luals.github.io/.

The plugin's README itself covers the supported extension and the installation options, so Oksana copies both addresses into her guide for readers with questions beyond those topics.